**Q: Research tool comes back nearly empty. Does diligence-issue-extraction fall back to the web automatically?**

No. Under its "no silent supplement" rule, this skill from the corporate-legal plugin of Anthropic's claude-for-legal repository tells Claude what to do when the configured legal research tool returns few or no results for a legal basis that a finding needs. Claude is to report what was found and stop, and not to fill the gap from web search or model knowledge without asking.

It then offers four options: broaden the search query, try a different research tool, search the web with results tagged `[web search — verify]` (to be checked against a primary source before relying on them), or flag the point as unverified and stop. The skill leaves the decision to accept lower-confidence sources to a lawyer.